Lucía hosts a small inventory MCP server on an `*.azurewebsites.net` address and wants warehouse managers to use it as a Claude connector. When she tries to add its URL to her API's app registration in Microsoft Entra ID, Entra refuses it.

Her tenant hasn't verified that domain. By default, Entra rejects such a URL (a vendor's hostname is another example) as an Application ID URI while the registration issues v1.0 access tokens. Before adding the URL, she selects **Manifest**, sets this value in the `api` object and selects **Save**:

```json
"api": {
  "requestedAccessTokenVersion": 2
}
```

The change alters the access tokens that every calling app gets for this API. Lucía must first confirm that every service validating those tokens accepts v2.0 tokens, including the MCP server, whoever runs it. If one can't, a separate app registration, a custom domain or `use_guid` are the alternatives.